The `cost_usd` figure for a `/claude-api build-eval` run is worked out after the run from fields on each `results.jsonl` row. The runner does not compute it. The calculation is `model` × `usage`, plus `judge_model` × `judge_usage` when those are present, with cache writes priced at 1.25× the input price. In model-graded evals, where a judge model scores the outputs, omitting the judge fields hides up to half of the real cost.